Files such as `pyproject.toml`, `requirements*.txt`, `Pipfile`, `uv.lock` and `poetry.lock` decide which release of the `anthropic` Python SDK a project gets, so an upgrade from 0.x to 1.x has to search them along with the code. Two kinds of entry matter there. Every `anthropic` entry is a pin to change, for example to this range:

```
anthropic>=1,<2
```

The second kind is any `httpx-aiohttp` entry, and the search should also cover its underscore spelling, `httpx_aiohttp`.